Two nearly identical agents power a camping-gear rental site's trip planner. The team wanted most conversations served from the United States and a few served globally, so the developer duplicated the agent, and now every prompt edit has to be made twice.

One agent is enough in Claude Managed Agents (beta). The `inference_geo` field of the `model` object pins the geography that serves the agent's model requests, and it takes `"us"` or `"global"`. She sets the usual value at agent creation (TypeScript):

```typescript
model: { id: "claude-opus-5-6", inference_geo: "us" }
```

A value in a per-session `model` override is applied as well, which covers the exceptions at session creation:

```typescript
agent: {
  type: "agent_with_overrides",
  id: "agent_abc123",
  model: { id: "claude-opus-5-6", inference_geo: "global" },
}
```

A `model` override does not carry over the agent's own `effort`, so she repeats that field if the agent sets one.